**Keeping Sentry tokens out of `.env`, arguments and prompts**

Three places where a Sentry token could end up, the `.env` file, a command-line argument and the agent prompt, stay free of one in the Sentry triage quickstart for Claude Managed Agents. The access token and refresh token go directly into an Anthropic vault after an OAuth grant obtained with PKCE. The vault credential is made with `ant beta:vaults:credentials create` and then probed with `ant beta:vaults:credentials mcp-oauth-validate`. The script in anthropics/claude-quickstarts that does this work is `oauth_setup.py`.